Capacity planning across Fable models involves two rate limits: a pool shared by Claude Fable 5 and Claude Fable 5.1, and a separate limit for Claude Fable 5.2. Priority Tier is not an option on either Claude Fable 5.1 or its successor. Organizations using CMEK have one more gap to plan for, because structured outputs cannot be used there with `claude-fable-5-2`.